The string `2026-10-21` appears as a header value in the example request that lists an RBAC Group's members through the Claude API. In curl, the line that sets it is:

```bash
-H 'anthropic-version: 2026-10-21'
```

The header's name is `anthropic-version`, and the beta List RBAC Group Members endpoint treats it as an optional string. Use of this endpoint, a GET on `/v1/organizations/rbac_groups/{rbac_group_id}/members`, is restricted to Claude Enterprise organizations.